**Reading, streaming and counting Claude's reasoning**

Three tasks come up for a developer who wants to examine how Claude reasons: reading the reasoning, receiving it as a stream, and finding out how many tokens it takes. Claude Platform allows all three with adaptive thinking, where the developer handles the reasoning through thinking blocks. For a guide that puts these tasks together, Anthropic's Claude cookbook has an entry named "Work with thinking blocks."